**What Claude needs to read when a job is cut short**

When an application abandons an async tool call on the Claude API, Claude should learn three things, in a fixed order. It should learn which work is meant, so the text opens with an identifier such as a job ID. It should see leftover output, so anything not delivered so far comes next. It should know that no verdict exists, so the text ends with `This tool call was stopped before it finished. Its outcome is unknown.` Together, these parts make up the `content` of the call's `failed` result.